**We're on Google Cloud (Anthropic managed). Do I validate our external key against api.anthropic.com with my Anthropic API key like everyone else?**

No. On Google Cloud (Anthropic managed), the Validate External Key call from the Claude API's beta organization API goes to `claude.googleapis.com` and authenticates with a gcloud application-default access token instead of an Anthropic API key:

```bash
curl https://claude.googleapis.com/v1/projects/$ANTHROPIC_GOOGLE_CLOUD_PROJECT/locations/global/claudeOrganization/invoke/v1/organizations/external_keys/$EXTERNAL_KEY_ID/validate \
    -X POST \
    -H 'Content-Length: 0' \
    -H 'anthropic-version: 2026-10-21' \
    -H "Authorization: Bearer $(gcloud auth application-default print-access-token)"
```

`ANTHROPIC_GOOGLE_CLOUD_PROJECT` fills the project segment of the URL, and `EXTERNAL_KEY_ID` is the ID of the External Key. The POST has an empty body, and the location segment of the path is `global`.